**Why one API key is enough for the workshop's tools**

Local mock data stands behind each tool that the exercise agents use, which removes any need for external services or additional credentials. A participant therefore brings only an Anthropic API key and a Python installation at version 3.10 or newer. That version floor comes from the modern type syntax used in the Claude Agent SDK for Python. These two items are the complete prerequisites for the Agent SDK Workshop in `anthropics/agent-sdk-workshop`.